"Nothing exists, according to the API," an engineer at a restaurant franchise group tells her manager. Her tool should mark each Claude project with its restaurant brand, but every call returns `404`, whichever project she tries.

The tool uses project tags, a beta feature of the Admin API, and one diagnostic call narrows the problem. She should list the tag keys with the same Admin API key and the same headers. If that call also returns `404`, the endpoints aren't available to the request, and there are three causes to rule out:

1. The beta header `ce-project-tags-2026-10-09` is missing. It belongs on every request.
2. The Admin API key was issued for a parent organization. She needs a key from the organization that holds the projects.
3. Her organization doesn't have access to project tags.

If the group's head office supplied the key, the second cause is a sensible one to check first.